**How does the 3-statement-model skill get from net income to operating cash flow? The deferred tax sign always trips me up.**

The formula reference for the 3-statement-model skill (model-builder plugin, anthropics/financial-services) builds cash from operations (CFO) like this:

```
  Net Income (LINK: IS)
  + D&A (LINK: DA schedule)
  + Stock-Based Compensation (SBC) (LINK: IS or Assumptions)
  - ΔDTA (Deferred Tax Asset) (LINK: NOL schedule; increase in DTA = use of cash)
  - ΔAR (LINK: WC)
  - ΔInventory (LINK: WC)
  + ΔAP (LINK: WC)
  = CFO
```

Net income comes from the income statement (IS). The change in the deferred tax asset comes from the net operating loss (NOL) schedule and is subtracted, because this structure treats an increase in the DTA as a use of cash. Changes in receivables (AR), inventory and payables (AP) link to the working capital (WC) schedule.